After a month in production, a recipe app's tool-using agent on the Messages API has a long list of complaints. It occasionally calls the wrong tool, it costs more than planned, and users say daily that answers take too long. The developer wants to rewrite everything at once and does not know where to begin.

The way to start is with the problem that bothers the developer or the users most, and then to apply the fix that suits that problem. Here the loudest complaint is the wait, so the matching fixes are running independent tool calls in parallel and streaming. Had wrong calls hurt most, the fixes would be clearer tool descriptions, an eval and strict tool use. For cost, they would be measuring input tokens, caching tool definitions and programmatic tool calling.